**Dedicated key or workspace for preserved-thinking replays**

A dedicated API key or workspace inside the organization that produced a capture is the ideal credential for replaying it against the Claude API. Any key from that same organization is acceptable. Preserved thinking, found on models such as Claude Fable 5.1 and Claude Sonnet 5.5, binds thinking blocks to their conversation, and a replay is meant to diagnose where an app's harness edits history. With another organization's key the capture is not diagnosed, and the run says nothing about the harness.